**Is there one Zoom Phone ID I can join recordings, call history and webhook events on?**

Don't count on one. The Zoom plugin for Claude, in its phone reference, says not to rely on a single identifier across all endpoints. To tie recordings, call path or history, and webhook events to the same interaction, it advises persisting every call identifier emitted at each phase of the call's lifecycle. Those identifiers then go into a correlation table whose key is your own internal interaction ID. Difficulty linking these records is among the common recent Developer Forum questions that the reference collects.